Enterprise-managed authorization for MCP connectors is a Claude feature aimed at IT departments and admins. It is available on two account types, Team and Enterprise. The Claude changelog entry for the feature lists the product as Claude, the department as "IT and admins", and Team and Enterprise under account type.